When every scope on an Enterprise Admin API key belongs to the Compliance API, people in a Claude Enterprise organization may also call that key a Compliance Access Key. If the key's only scope is `read:analytics`, its second name is Analytics API key. Each label describes a key restricted to that one set of scopes, so a key mixing `read:analytics` with Compliance API scopes fits neither description.